**Q: We rolled out the Claude Office add-in against our own cloud, and now one person can't see it at all and another can't connect. Where do I even start?**

Start with `/claude-for-msft-365-install:debug`. It is the troubleshooting command in Anthropic's claude-for-msft-365-install plugin, and its job is to diagnose deployment issues with the Claude Office add-in. The issues named for it are stale config, connect failures and a missing add-in, so both of your cases fall within what it covers. If the complaint is instead that a user's chat history looks missing, a different command is the reference: `/claude-for-msft-365-install:export-data` covers the exact on-disk paths and what to check in that situation.